One token-fetching routine for Claude API federation will not run unchanged on both Azure Container Apps and a VM. On Container Apps, App Service and Functions, the code reads its URL from `IDENTITY_ENDPOINT`, copies `IDENTITY_HEADER` into the `X-IDENTITY-HEADER` header, and sends `api-version=2019-08-01`. VMs and VM Scale Sets send `Metadata: true` and `api-version=2018-02-01` to `http://169.254.169.254/metadata/identity/oauth2/token`. That address is the Azure Instance Metadata Service (IMDS), which is unreachable from the first three platforms.